A newly hired support agent at an internet provider takes a call about a tangled billing and service problem. He does not know which help article applies, how to word a reply, or what step to take next. His trainer wants a tool that supports him during the conversation.

Amazon Q in Connect, the customer service assistant of Amazon Connect, uses Claude to give agents four kinds of help, as listed in Anthropic's case study. It provides real-time AI assistance for handling complex customer inquiries. It runs automated documentation search and surfaces the relevant information. It offers suggested responses based on the customer's context and history. It also recommends actions for the agent to take. Those map onto the new hire's gaps: the article, the wording and the next step.